Claude Tag, the product for working with Claude in workspace channels and threads, answers most questions in a few seconds. Larger jobs, such as drafting a doc or fixing a bug, take longer. For those, Claude lets the requester know right away that it is on the task, often with a quick reaction. It then works in the background and shows its progress as it goes.